**The tool call succeeded on the new certificate: what remains?**

One task is left when you supplied your own server certificate for a Claude Enterprise MCP tunnel and have moved it to a new certificate authority (CA). Hand an Owner the fingerprint you saved for the previous CA. The Owner opens the tunnel from **Organization settings > Tunnels** in claude.ai, finds that fingerprint under **Certificates** and revokes it. Asking any earlier is risky, because revocation breaks requests at once wherever that CA is still in use. This last step is "Revoke the old CA", and it's omitted when that CA had been revoked beforehand.